Months after his weekend patch went into the Anthropic SDK for Rust, a game developer rereads his employment contract and realizes that his studio has rights to code he writes. He never asked the studio for permission. Does he have to tell anyone?

He does. He signed the project's Individual Contributor License Agreement v2.2, which contains representations, that is, statements a contributor makes about their work. In section 4 he represented that he was legally entitled to grant the license and that an employer with such rights had given permission, waived them, or executed a separate Corporate CLA with Anthropic, PBC.

Section 8 (Notification) has contributors agree to notify Anthropic, PBC of any facts or circumstances they become aware of that would make these representations inaccurate "in any respect". His discovery about the studio's rights is such a fact, so he notifies the company.